Kenji inherited a colleague's Python script that tests a Claude prompt against a dataset. It finishes silently and leaves a variable named `results`. He needs to know what is inside before he builds a report on top of it.

The script follows the evaluation pipeline from the Claude Academy course "Building with the Claude API", which returns an array with one object per test case. Kenji can inspect it like this:

```python
print(json.dumps(results, indent=2))
```

Every object carries three keys:

- `output` is the complete response from Claude.
- `test_case` is the original test case that was processed.
- `score` is the evaluation score.

His report can therefore place each input beside Claude's answer and its score. He should check one thing first: in the course's initial version of the pipeline, the score is hardcoded to 10 until real grading logic is added.